Three analysts contributed slides to one pitch, and each wrote large amounts in a different style. The person merging their work cannot tell real conflicts from mere notation. The `extract_numbers.py` script in the ib-check-deck skill (Pitch Agent plugin, Anthropic's anthropics/financial-services repository) addresses this in three ways. It normalizes units, so $500M, $500MM and $500,000,000 count as the same number. It categorizes values into groups such as revenue, EBITDA, multiples and margins. It then flags cases where the same metric category shows conflicting values on different slides. The skill calls this step "the part most likely to catch something a human missed on the fifth read-through."